**Fuzzy matching and ordering results in a Confluence query**

To match Confluence pages by part of a title and sort them by modification date in descending order, combine a contains match with a sort clause:

```
type = page AND title ~ "onboard*" ORDER BY lastmodified DESC
```

The `~` here is the contains/fuzzy operator of Confluence Query Language (CQL). Alongside it, the confluence plugin's API reference in Anthropic's claude-tag-plugins repository lists `=`, `!=`, `!~`, `>`, `>=`, `<`, `<=`, `IN` and `NOT IN`. Logic is expressed with `AND`, `OR`, `NOT` and parentheses, and the general sort form is `ORDER BY <field> [ASC|DESC]`.